**Our nightly verifier reads only the most recent Access Transparency events from the Activity Feed. Does a clean run also re-check last year's events?**

It does not. When verifying the transparency log (beta), the re-check step confirms that an event you verified before is still served with the same index and the same leaf bytes (its encoded log entry). That comparison covers only the events the run reads again, so a run limited to recent events re-checks just those.

For older events, verify again the copies you kept from earlier runs. Every complete run ends by saving the verified checkpoint and a record of each verified event, and those kept copies are what you return to.